A small team behind a recipe-scaling app runs Claude through their AWS account and has been hand-writing permission documents for each new hire. They wonder whether ready-made options exist. Claude Platform on AWS controls access through AWS IAM, and AWS provides five managed policies for it: `AnthropicFullAccess`, `AnthropicReadOnlyAccess`, `AnthropicInferenceAccess`, `AnthropicLimitedAccess`, and `AnthropicSelfHostedEnvironmentAccess`. Every one of the five applies to `Resource: "*"`, so none is tied to a single workspace.

For the lead engineer who must do everything, `AnthropicFullAccess` grants `aws-external-anthropic:*`, meaning every action in the service's IAM namespace. For a teammate who only looks things up, `AnthropicReadOnlyAccess` grants `Get*`, `List*`, and `CallWithBearerToken`. The last of these is the action that lets a principal authenticate with an API key.